**GitHub's SSE MCP endpoint as a use case**

`https://mcp.github.com/sse` is the GitHub URL that the plugin-dev mcp-integration reference gives as an example of an official hosted service using the SSE (Server-Sent Events) type of Model Context Protocol (MCP) server in Claude Code plugins. The reference lists other hosted MCP servers under the same use case. It also names a second use case, custom hosted servers, in which developers deploy their own MCP server and expose it via HTTPS plus SSE.